**Q: Where can I read how Clio is built? A summary isn't enough for me, and I'd like the technical side.**

Read Anthropic's Clio research paper. Clio is Anthropic's system for aggregated, privacy-preserving analysis of how its products are used, and the paper gives detailed information on its architecture and on the privacy evaluations that Anthropic ran on it. The same paper also describes the different version of Clio that Anthropic uses to improve its safety systems. That version matters for a full picture, because results from safety-focused runs can be linked back to individual accounts, with access limited to a small number of authorized staff, whereas research and aggregate-usage runs report only broad patterns.